**Q: In what order should a webhook handler for Zoom RTMS events verify, reply and do its work?**

Verify first, reply next, process last. That is the order in the Express handler on `/webhook` from the RTMS (Real-Time Media Streams) bot example in the partner-built Zoom plugin for Claude (anthropics/knowledge-work-plugins). It reads the `x-zm-signature` and `x-zm-request-timestamp` headers and returns 403 when the signature is invalid. Otherwise it sends a 200 right away, since the example notes that Zoom expects a 200 within 3 seconds, and only then handles the event asynchronously.

```javascript
const signature = req.headers['x-zm-signature'];
const timestamp = req.headers['x-zm-request-timestamp'];

if (!verifyWebhookSignature(req.body, signature, timestamp)) {
    return res.status(403).send('Invalid signature');
}

res.status(200).send();
```

Here `verifyWebhookSignature` is the example's HMAC-SHA256 check.